The QuickBooks report traps file in Anthropic's Small Business plugin gives a rule for the duplicate rows in the QuickBooks sales-by-customer summary. Before ranking, summing or computing concentration, a skill drops every row whose metadata type marks it as a total. The parent summary row is kept, since it is the real one. The file notes that sales-by-product is unaffected by this double-counting, because that report has no parent/child structure.